# Full content mode (`content`)

Full content, written `content` in the Anthropic SDK, is the OpenTelemetry content mode that gives the most visibility into Claude API traffic. Its spans, the steps that make up a trace, include model prompts and responses on top of everything that the default Metadata only mode exports, such as identifiers, timing, status, and token counts. With it you can see why a run failed or was slow, read full conversations, and build evals from real traces.